Having Claude state a default value outright, rather than omit the field, is one way to shrink a schema's compiled grammar on Claude 5.5 and earlier models, Claude Mythos Preview among them. The field then goes in the `required` list, which removes the rough doubling that an optional parameter causes in part of the grammar's state space. Converting parameters to required where possible is the advised fix for two structured outputs problems: hitting the cap of 24 optional parameters and receiving `Schema is too complex for compilation.`